Just after deploying his team's Claude Code sign-in service to Cloud Run, Ravi, a backend developer at a travel company, opens it and gets `403 Forbidden`. The request never arrives at the container.

For Claude apps gateway, this symptom means Cloud Run's invoker IAM check is still enabled. The check has to allow unauthenticated requests, since the gateway runs its own OpenID Connect (OIDC) sign-in and its clients don't send a GCP token. Ravi can add either flag to `gcloud run deploy`:

* `--no-invoker-iam-check` disables the check, with no `allUsers` binding to manage.
* `--allow-unauthenticated` grants `allUsers` the `run.invoker` role, for organizations that don't allow the first flag.

Whichever he picks, he must keep `--ingress` set so that the service stays limited to the corporate network. He redeploys with `--no-invoker-iam-check` and `--ingress=internal`, and the gateway's sign-in authenticates requests once they reach the container.